An operations manager supporting a product team notices that the team's information is scattered. Tickets live in one system, discussions in another, mockups in a third, and customer comments somewhere else. Before rolling out a Claude plugin to the product managers, he asks what should be hooked up to get the most from it.

The listing for the Product Management plugin in the Claude marketplace on claude.com gives a recommendation. For the richest experience, it says to connect six kinds of tools via MCP, the Model Context Protocol: a project tracker, chat, a knowledge base, design tools, analytics, and user feedback platforms. His scattered systems fall into these categories, with tickets in the project tracker, discussions in chat, mockups in design tools, and customer comments in user feedback platforms. The knowledge base and analytics complete his connection checklist.